After a trade show, an events manager has three leads: one with a full email address, one with a name and employer, and one with only a name scribbled on a napkin. She wants to know how each will be found.

In the Common Room plugin, the contact-research skill has Claude query Contact with the `commonroom_list_objects` tool, choosing a filter by what was given:

| Given | Filter |
|---|---|
| Email address | `memberEmail` `eq` the full address |
| Name + company | `fullName` `like` the name and `companyWebsite` `eq` the company's domain |
| Name only | `fullName` `like` the name |

The email filter is the most reliable. For a name plus company, Claude shows the matches if there are several. For the napkin lead, if several people match, Claude shows a brief list and asks her which one she means.